**After the acquisition, a different route to the model**

A small company that writes product descriptions for garden centers has been bought, and its new parent provides Claude through Microsoft Foundry. The lead developer's TypeScript service currently depends on `@anthropic-ai/sdk` and creates an `Anthropic` client. She wonders whether she has to write her own adapter for the Microsoft route.

She does not, because Foundry is one of the platforms that the Anthropic TypeScript SDK supports. The support lives in a dedicated package:

```bash
npm install @anthropic-ai/foundry-sdk
```

That package provides the `AnthropicFoundry` client, which is the class to use when Claude is reached through Microsoft Foundry. The other platform packages serve other providers: `@anthropic-ai/bedrock-sdk` is for Amazon Bedrock, and `@anthropic-ai/vertex-sdk` is for Claude Models on Google Cloud (Google managed). Anthropic's Microsoft Foundry setup guide has detailed steps with code examples.